**Summing customer rows leaves some usage out**

Adding up only the rows that carry a `uprof_…` ID misses any usage that isn't tied to a customer. Code execution container time is metered outside requests, so a per-profile report from the Usage and Cost Analytics API doesn't list it under a Linked billing customer's profile. Usage that named no user profile has no customer to appear under either. Both kinds are reported where `user_profile_id` is null. Linked billing comes with Claude Platform OAuth, which is in beta and can change.